Oksana's florist shop shows Gusto as connected, badge green, and the company reports a headcount. She assumes payroll can be staged right away.

The payroll-prep skill in Anthropic's small-business plugin does not accept a green connection badge as proof that data is there. Before staging anything, it has Claude pull the roster with `list_employees` and the schedules with `list_pay_schedules`. If the company reports a headcount while either list comes back empty, or if the `list_payroll_blockers` call errors instead of answering, Gusto is connected but not delivering.

In that case Claude is to stop the staging path and say so in one line, for example "Gusto is connected but returned no employees or pay schedules, so I cannot stage a run against it". It then offers the spreadsheet path, where Oksana uploads her hours. A run is never built from an empty roster.